**Do I really have to write an SSE parser just to see why my agent misbehaved? And can anyone on my team look?**

No parser is needed for debugging. Claude Managed Agents has a session viewer in the Console for no-code inspection. In the Console sidebar, choose **Managed Agents**, then **Sessions**. From there you can open a session and read its transcript, raw events, tool calls and cost, which makes it the place to start before you write code that parses the event stream yourself.

Access is restricted, though. The session viewer is available to Developers and Admins only, so a teammate without one of those two roles can't use it.